Switching a Windows app on the Zoom Meeting SDK into Custom UI mode comes down to one line, written during setup ahead of the `InitSDK(initParam)` call. The partner-built Zoom plugin in Anthropic's knowledge-work-plugins repository labels that line critical in its "Custom UI Video Rendering" example, since it is what makes the app run in Custom UI mode. The line sets the `optionalFeatures` field of the `InitParam` to `ENABLE_CUSTOMIZED_UI_FLAG`:

```cpp
InitParam initParam;
initParam.obConfigOpts.optionalFeatures = ENABLE_CUSTOMIZED_UI_FLAG;
SDKError err = InitSDK(initParam);
```